A developer writing Claude API code in Java sometimes needs a class or builder method whose exact spelling is unknown. The quick fix is to inspect the Anthropic Java SDK's jar from a shell. One option filters the jar's contents by keyword, ignoring case:

```
jar tf <anthropic-java-core jar> | grep -i <term>
```

The other option inspects a model class directly:

```
javap -classpath <jar> com.anthropic.models....
```

Speed is adequate in both cases, so these two commands, `jar tf` with `grep` and `javap`, cover name lookup.